An oncologist leading a trial plans a biopsy for every participant. Her draft lists only the side effects of the drug, and a colleague asks whether that covers everything that could go wrong.

Section 2.3.1 Known Potential Risks, in the FDA clinical protocol template of the clinical-trial-protocol skill (anthropics/healthcare repository), asks for more. It wants any physical, psychological, social, legal, economic or other risks to participants that the Principal Investigator (PI) foresees, addressing both immediate risks and long-range risks.

The biopsy triggers a further requirement. When a risk relates to a procedure proposed in the protocol, the template asks the writer to describe the alternative procedures that were considered and to explain why they are not included. As PI, she would add the biopsy's risks, name the alternatives her team looked at, and give the reasons they were left out.